On a Windows computer, where you sign in with the Claude Platform `ant` CLI decides where your code should run: the program needs to execute in the same environment so that it locates the sign-in. For Windows users who install the CLI with `curl -fsSL https://platform.claude.com/install/ant.sh | sh` and log in there, that shared environment for install, sign-in and code is Windows Subsystem for Linux (WSL).